**Where the reply file goes**

Ines is building a small internal form for a comic-book creation app so that a reviewer can read a safety case and submit an answer. Her first version saves the answer next to the case file and asks for write access to the whole bucket.

Enterprise Frontier Safeguards (EFS, in beta) keeps cases and responses apart. In a customer-owned Cloud Storage bucket, Safety Case files sit in the folder named after your Anthropic organization ID:

```
<organization ID>/review-cases/<id>.json
<organization ID>/review-responses/<case_id>.json
```

The form reads from the first path and writes to the second. Responding requires permission to create files under `review-responses/`, and create access should be limited to that folder. The setup file doesn't grant your team this access, so Ines adds it in Google Cloud IAM.